**The answer was fine, but not what I pictured**

*I asked Claude to "summarize this meeting." I expected bullets, something short, and maybe suggested follow-ups. Shouldn't that be obvious?*

None of those expectations made it into the prompt. Being clear and direct is a general principle for prompting current Claude models: state the output you want, including its format and constraints. Follow-ups go beyond what a summary strictly requires, so ask for them outright instead of hoping Claude infers them from a vague request. For example:

```text
Summarize this meeting in five bullet points, one sentence each. After the summary, suggest follow-up actions.
```

Here the bullets set the format, the counts set the constraints, and the last sentence explicitly requests the extra work.